History and live stream share a single record of what has been seen when PHP code rejoins a Claude Managed Agents session. Past events come from `$client->beta->sessions->events->list($session->id)->pagingEachItem()`, and each `$event->id` becomes an array key. Tailing starts afterwards over `$stream`, the object returned by `streamStream()`. A known key means `continue`; an unknown key is stored first and its event processed next.

```php
foreach ($stream as $event) {
    if (isset($seenEventIds[$event->id])) {
        continue;
    }
    $seenEventIds[$event->id] = true;
    echo "{$event->type}: {$event->id}\n";
}
```

That shared record is the `$seenEventIds` array, which starts empty and is filled from the listing before this loop begins.